**sec-default at `tool.offer`**

At `tool.offer`, Claude Code's sec-default mod continues past the user tier (a person's installed plugins) for tools whose provider tier is `prepend` or `append`. It does the same by name for three groups: tools of a server that policy names or delivers, including one on `allowedMcpServers` that a person configured; tools of a plugin that policy seats or turns on, including one left in the `user` tier; and every `mcp__` tool where the server file cannot be read. Other tools pass. Because `provider` is the tool's, a person's plugin can still keep a built-in tool from the model inside an organization's agent.